A platform administrator reviewing her company's MCP servers finds one built on the background-job support in the `2025-11-25` release of the Model Context Protocol. She asks whether that support is still part of the core protocol under the newer design.

SEP-2663, the Tasks Extension proposal created on 2026-04-27 and now Final, takes it out. The `tasks` feature in the `2025-11-25` specification was experimental and served as a stopgap until MCP had an extension mechanism. With extensions formalized, the proposal removes that version of tasks from the core protocol and moves the feature into an official extension, identified as `io.modelcontextprotocol/tasks`, with an updated design. Her team should plan around the extension instead of the experimental core feature. Before changing the server, they should read the current MCP specification and changelog, because SEP-2663 does not reflect changes made after it was finalized.